**`claude --plugin-dir`: load a local plugin in Claude Code**

The `--plugin-dir` flag starts a Claude Code session with a plugin loaded from a folder on your machine. A plugin is a folder that packages skills, MCP connectors, commands, and agents. Pass the path to that folder. For a plugin named `expense-reports`, run this from the folder that contains `expense-reports`:

```bash
claude --plugin-dir ./expense-reports
```

The session uses your working copy of the plugin, so you can test it before you push anything to GitHub.